An on-demand compaction request (Claude API beta `compact-2026-09-04`) fixes the reference copy of the messages it carries. Once the resulting `compaction` block is adopted, meaning first sent at the front of the history, nothing before it is transmitted. The kept turns that follow the block are nonetheless checked against the summarized messages as they stood when the compaction request was sent. Leave those messages untouched from that moment until adoption.